**Why one law firm got a notice and another didn't**

Two firms were removed from a deposition summarizer on the same day. One received an email from Anthropic; the other heard nothing. An admin had removed the second firm by hand, while a script had removed the first.

The route explains the difference. With Linked billing in Claude Platform OAuth (beta), unlinking from your back end, through `auth.claude.com` or through the Claude API, leads Anthropic to email the customer's members who hold the Admin or Billing role. Choosing **Unlink** in the Claude Console sends no such email.

Moving every removal to the script wouldn't settle the matter, since Anthropic makes no guarantee that an email is sent or that it arrives. The summarizer should send its own message to the firm on every unlink, whichever route was used.